The `retrieve` method on deployment runs returns one record of a trigger attempt in Claude Managed Agents (beta header `managed-agents-2026-04-01`), given its `drun_` ID. Its HTTP equivalent is `GET /v1/deployment_runs/{deployment_run_id}`. A handler for a `deployment_run.*` webhook event finds the ID to pass in `data.deployment_run_id`; these events are delivered for scheduled runs, and manual runs do not emit them. In the Python SDK:

```python
run = client.beta.deployment_runs.retrieve(run_id)
```